**A picture that showed up as words inside tmux**

Caleb wrote a Claude Code mod that draws a small status picture. Whenever he worked inside tmux, he saw only the picture's text description.

The element is a mod's `Image`, and the text was its `alt` value. Claude Code 2.1.310 (October 23, 2026) improved `Image` so that it draws inside tmux, where it had shown only its `alt` text. The improvement came with these conditions:

- tmux has `allow-passthrough` on.
- tmux has `focus-events` on.
- The terminal is kitty, Ghostty, or iTerm2 3.5+ with fullscreen rendering.

Caleb uses Ghostty, which is on the list, so he updates Claude Code and turns on both tmux options. A teammate on an iTerm2 version older than 3.5 falls outside the supported set.